**Q: Coming from a team that keeps all configuration as code. What's the equivalent for agents and environments on Claude Platform?**

Use `ant apply`, part of the `ant` CLI. It manages Claude Managed Agents resources as code: agents, environments and other resources live as files in your repository, where version control tracks them like any other file. An agent might be kept in `./agents/summarizer.md`, for instance. After you run `ant apply`, the file `claude-lock.json` holds an entry under `resources` named after each resource file, and each entry carries an `id`. Those IDs are what you pass to `ant beta:sessions create` through `--agent` and `--environment-id` when you want to run the applied agent from the shell.